**Q: We're on Claude Models on Google Cloud (Anthropic managed). To get EFS for our staff, I figured I'd open the Verification Portal from the internal organization. Our customers are served from a different one. Right approach?**

No, go through your Anthropic account team for the internal organization. When a company on Claude Models on Google Cloud (Anthropic managed) serves customers from a separate organization, that customer-serving organization is the one that applies for Enterprise Frontier Safeguards (EFS, in beta). To use EFS internally too, you contact the account team and leave the Verification Portal, Anthropic's site for program applications, unopened from the internal organization. Claude Platform on AWS works the same way.